Two misconfigured cron jobs turned up during a cleanup at a real estate portal, both failing against Anthropic's Compliance API all day. One sends no key at all. The other has a valid key that lacks the scope its endpoint requires. The developer wants to know which is eating the team's request allowance.

It is the second one. Authentication failures are rejected before the rate limiter and consume no quota. That covers a missing key, an unrecognized key, and a Claude API key used in place of a Compliance Access Key or Admin API key. A valid key without the required scope spends one quota unit before its 403 is returned. The exception is the Security posture endpoint, which checks scope first, so that 403 uses no quota.

The fix for the costly job is creating a key that carries the missing scope, then resending.